**`OTEL_LOG_USER_PROMPTS=1` logs just the text the user types, right? We also have detailed beta tracing on in Claude Code.**

Not with that combination. Under detailed beta tracing, `OTEL_LOG_USER_PROMPTS=1` exposes considerably more than typed prompts. Claude Code's trace spans then also carry the new user messages, tool results and system reminders sent with each request, along with system prompt text and model output. In addition, the `claude_code.system_prompt` event carries the complete system prompt. All of this comes on top of what the variable already does, which is to add the prompt text to `user_prompt` events in the `prompt` and `prompt_text` attributes.